`order_by=created_at` is the default order of `GET /v1/compliance/apps/sessions/remote`, which lists cloud-run sessions in the Claude Compliance API. It is the order to use for sessions older than the 30-day window that limits `order_by=updated_at`. The 400 for a bound outside that window says so directly:

```text
With order_by=updated_at, updated_at.gte or updated_at.gt must be within the last 30 days. To read older sessions, use order_by=created_at.
```